`items.multiagent.multiagent_20261001` is part of the multiagent orchestration configuration that the Anthropic Terraform provider's `anthropic_beta_agents` data source returns for an agent. It holds three read-only attributes:

```text
items.multiagent.multiagent_20261001
  advisor (Attributes)
  subagents (Attributes)
  workflows (Attributes)
```

The first, `advisor`, says whether the session's primary thread can consult an advisor model. The second, `subagents`, says whether the agent can spawn session threads. The third, `workflows`, says whether the agent can start workflow runs.